Kofi volunteers as webmaster for a community choir with almost no budget. He has an account with a privacy policy service and pays nothing for it. He would like to manage the choir's policy by talking to Claude, but he suspects that the connection is reserved for paying customers.

His account is with iubenda, and the suspicion is unfounded. The iubenda plugin for Claude, which appears in the Claude marketplace as "iubenda: Privacy policy & cookie banner", works with every iubenda plan. Its listing states this directly: "Works with every iubenda plan, including the free one." Kofi therefore doesn't have to move to a paid iubenda plan for the plugin to work. He can stay on the free plan, add the plugin to Claude, and ask Claude for help with the choir's site.